Per-message effort and the top-level `effort` value are the two means of changing how much Claude Fable 5.2 thinks during a conversation. They differ in what happens to the prompt cache. Per-message effort is in beta, requires the `mid-conversation-output-config-2026-07-01` header, and preserves the cache. Setting a new top-level `effort` on the next request can invalidate the cached messages. Per-message effort is available on certain platforms, and the top-level value is the fallback where it isn't.